Amara, who is preparing a business plan for a tutoring service, submitted a request for a market estimate and expected files to appear. Instead, Claude replied by asking which region she meant and how many years ahead to look. She wondered whether her prompt had been faulty.

This is normal behavior in Claude Cowork, the workspace in Claude that handles market sizing. After the initial prompt, Claude may ask questions about things like market focus, geographic scope, time horizon and existing assumptions. It then builds a plan, which Amara can review in the sidebar. The questions and the plan help Claude produce more targeted, finished analysis with less back-and-forth later. Amara's next step is to answer each question, mention any assumptions she already holds about the tutoring market, and then read the plan.